**NaN training loss in scvi-tools**

"Training loss is NaN" is an issue listed in the troubleshooting guide of the scvi-tools skill in Anthropic's Bio-Research plugin (anthropics/knowledge-work-plugins). The guide attributes it to numerical instability, bad data or learning rate issues, and gives three fixes: filter problematic cells and genes, drop cells with zero counts, and use gradient clipping, which it says is built into scvi-tools. In the code, `sc` is scanpy and `adata` is the AnnData object.

```python
sc.pp.filter_cells(adata, min_genes=200)
sc.pp.filter_genes(adata, min_cells=3)

adata = adata[adata.X.sum(axis=1) > 0].copy()

model.train(max_epochs=200, early_stopping=True)
```